**Splitting connector tool calls into reads and writes**

To learn whether a connector is mostly reading or writing, a Claude Enterprise organization can query `GET /v1/organizations/analytics/connectors` in the Claude API with a `read:analytics` key. Each tool call on a classified surface goes into one bucket and only one, decided by its trusted read-only annotation, and adding the buckets gives the day's total of classified calls. The unit is calls rather than users. An annotation saying read-only sends the call to `read_call_count`, one saying not read-only sends it to `write_call_count`, and the absence of a trusted annotation sends it to `unclassified_call_count`.